A `tool_reference` content block points to a tool by name. In the client-side tool search recipe from the Claude Cookbook ("Tool search with embeddings", Python, November 24, 2025), the handler for a `tool_search` call answers with a list of these blocks, one per discovered tool, in place of complete tool definitions. Each block carries two fields, `type` and `tool_name`.

```python
{"type": "tool_reference", "tool_name": "get_stock_price"}
```